**Memo: which number goes in the migration summary, and why one more run comes first**

You asked why the summary of our Claude cost-reduction work does not quote the eval scores we already have. Those scores chose the model, the prompt and the effort setting one after another. Each selection was made on the data that picked it, and three such selections overstate the combined win. The figure we will report comes from the joint confirm, a pre-registered run that evaluates model, prompt and effort as a single configuration.

A second reason concerns effort. Our winning prompt was selected at the earlier effort point. How prompt and effort interact directly has not been measured, so wording tuned while the model was thinking richly may not hold when effort drops. Making the last effort re-sample a joint confirm insures against that.

The run is set up as follows. It happens once the prompt climb is complete and, if re-testing one cheaper model × effort cell promotes that cell, after the promotion. It re-samples effort around the chosen point at n>=3 and uses held-out cases where any exist.

Before it starts, we write down three adoption gates:

1. Quality band: the held-out score stays within a named band of the incumbent configuration.
2. Cost margin: the candidate is strictly cheaper beyond a registered margin, at the stated pricing basis.
3. Mechanism: the effect we predicted is visible in the measurements. An edit meant to remove duplicate lookups, for example, must produce fewer tool calls.

The thresholds need to be agreed now, because they cannot be chosen once the results are visible.